**A 409 after resending a Claude Tag Bundle create request**

After a timeout or a 5xx response, a caller may not know whether a new credential or Bundle Domain (an allow or block rule) was saved on a Claude Tag Bundle. The beta API lets the caller resend the same request to settle the question, because a 409 comes back when the item was stored. This retry behavior holds for Create Bundle Credential and for Create Bundle Domain, both of which are `POST` requests under `/v1/organizations/claude_tag/bundles/{bundle_id}`.